# True or false: five claims about Claude Models on Google Cloud (Anthropic managed)

**"It is another name for Vertex AI."** False. Anthropic operates this platform. Claude on Google's Vertex AI is documented as "Claude Models on Google Cloud (Google managed)", and its feature availability does not carry over.

**"Claude Opus 5 has fast mode on the Claude API, so it has it here."** False. Claude Opus 5 has fast mode only on the Claude API, in Messages and Managed Agents. On this platform, Claude Fable 5.2 and Claude Mythos 5.2 have fast mode in Messages API requests, and Claude Opus 5.5 has it too. Other models are unconfirmed.

**"Sending `speed: "fast"` to Claude Opus 4.6 here is harmless."** False. The request returns a 400.

**"Claude Mythos 5.2 rejects `computer_20251124` here."** True. Claude Mythos 5.2 and Claude Fable 5.2 reject that computer use tool version everywhere but Amazon Bedrock. Claude Opus 5.6 and Claude Sonnet 5.6 also reject it on this platform. Use `computer_toolset_20260801`. Computer use itself is available, though the full set of accepted tool versions is unconfirmed.

**"US-only inference can be switched on once in the workspace's geo settings."** False. Those settings are read-only on this platform. The data residency parameter `inference_geo` is `"global"` by default, and every request that should run US-only must include this field, at 1.1x the price:

```json
{ "inference_geo": "us" }
```